**Automatic and explicit prompt caching compared**

Automatic caching and explicit cache breakpoints are the two ways to enable prompt caching in the Claude Messages API, and every active Claude model supports the feature. The explicit form needs at least one `cache_control` breakpoint on an individual content block. The automatic form is the easiest and needs a single top-level field, shown here with the Python SDK:

```python
client = anthropic.Anthropic()

response = client.messages.create(
    model="claude-opus-5-6",
    max_tokens=1024,
    cache_control={"type": "ephemeral"},
    messages=[
        {
            "role": "user",
            "content": "Analyze the major themes in 'Pride and Prejudice'.",
        }
    ],
)
```